Reading a draft analysis, a general counsel notices several grounds for withholding records that strike him as debatable. He asks why they were listed at all instead of being cut.

The draft came from the dsar-response skill in the privacy-legal plugin of Anthropic's claude-for-legal repository, which handles Data Subject Access Requests (DSARs). The skill tells Claude not to narrow the exemption list on a subjective call. Claude proposes exemptions where a good-faith basis exists and flags the uncertain ones, and the attorney narrows the list before the response goes out. The skill's reasoning compares two mistakes. Dropping an exemption that later turns out to apply is costly, because once material is disclosed the exemption is functionally gone. Over-asserting a plausible exemption can be corrected by the attorney in review. The skill sums this up as "Prefer the recoverable error."